**Q: New here. People keep saying "worker" when talking about self-hosting Claude Managed Agents. We never had one with the cloud setup, so what is it and who supplies it?**

A worker is a program running on your infrastructure. Claude stays on Anthropic's side and determines which tool to call next; the worker performs the bash and file tool calls on your machines and sends the results back. It can serve custom tools as well.

You haven't met one because a cloud environment leaves you nothing to host. Once you switch to a self-hosted sandbox in Claude Managed Agents (beta), the worker is a new piece that you run. On Claude Models on Google Cloud (Anthropic managed), running a prebuilt worker isn't an option, so you write your own.